A game studio localizes dialogue files with an agent built on Claude Managed Agents. Translators ask for some sign of life during long jobs. The lead programmer remembers a setting from the studio's chat prototype that streamed short "working on…" lines, and she searches the agent's configuration for it without success.

The prototype used thinking titles, short status lines that stream while Claude thinks. They are a beta available only on the Messages API, where a streamed request sets `thinking.display` to `"titles"` and sends the `thinking-display-titles-2026-12-01` header. Managed Agents doesn't offer them. An agent has no `thinking` field, so there is no display setting to change.

For the localization agent, session events are the way to follow progress. The studio should build the translators' progress view from the agent's session events.